The dcf-model skill in Anthropic's financial-services GitHub repository includes guidance for cyclical companies in a discounted cash flow (DCF) valuation. It recommends modeling through the economic cycle and normalizing margins at their mid-cycle level. Both trough and peak scenarios should be considered. Beta, an input to the cost of equity calculation, should be adjusted for cyclicality.